**How to sort subagent prompts before folding them**

Folding a subagent means moving its work into the main agent. The plan in the "as-tool" run of the single-agent-loop-kit support-desk example, from an audit on 2026-10-09, has prompt notes that collect what the fold step will need from each prompt: hard limits that belong in tools, persona to drop, instructions about other agents, and router rules that conflict. Its notes on three of these, plus the rules it keeps, suggest an order of work.

1. **Find limits that only a prompt enforces.** `returns.md` says "NEVER create a return unless check_return_eligibility returned eligible: true", yet `create_return` does not check this, which leaves the prompt as the only guard. "Never reveal a full address" sits in `account.md` and `router.md`, while `get_account` and `update_shipping_address` both return the full address, so the rule holds only as long as two prompts hold it. The plan says both limits belong in a tool.

2. **Remove personas.** The main prompt owns the voice. The plan drops "Remy, the cheerful Returns Concierge", the "ACCOUNT AGENT." label and the "You are the X specialist" openers in orders, shipping and diagnostics.

3. **Let instructions about other agents leave with those agents.** The router's "You MUST NEVER answer a customer question yourself." goes with the first fold, and its specialist list goes too.

4. **Carry over rules that still apply.** The plan keeps the date format from `shipping.md` (dates as "October 3"), the diagnostics rules (ERR lines matter, WARN lines are informational, five sentences, no pasted log lines) and the allowed return reasons. It adds that the reasons would be better as an enum on `create_return`.